`sshHostCommands` has user or managed scope, so it goes in `~/.claude/settings.json` or in the settings an organization deploys. It is unset by default. Only the Claude Desktop app reads this key, which defines SSH connections whose host is printed by a command. For managed entries, Desktop looks at one managed settings file or MDM policy on the computer. The key is ignored in server-managed settings. It requires Desktop v3.6556.0 or later on macOS or Linux, or v4.16336.0 or later on Windows, with a Claude account sign-in.